# Design note: locating bundled files from a Claude Code plugin's hook and servers

**Context.** Our Claude Code plugin bundles a post-processing script, an MCP `stdio` server, and an LSP server. Each must find files under the installed plugin, whose absolute path is `${CLAUDE_PLUGIN_ROOT}`.

**Hook.** We use shell form, where the command string is run by a shell, and quote the variable:

```json
{"hooks": {"PostToolUse": [{"hooks": [{"type": "command", "command": "\"${CLAUDE_PLUGIN_ROOT}\"/scripts/process.sh"}]}]}}
```

A hook resolves `${...}` at any position in `command` and `args`. We pass no further paths, because `process.sh` can read `CLAUDE_PLUGIN_ROOT`, `CLAUDE_PLUGIN_DATA`, and `CLAUDE_PROJECT_DIR` from its environment. Saved `userConfig` options arrive there as `CLAUDE_PLUGIN_OPTION_<KEY>`.

**Servers.** The `stdio` server gets its entry point through `args`, one of its three resolving fields alongside `command` and `env`:

```json
{
  "mcpServers": {
    "telegram": {
      "command": "node",
      "args": ["${CLAUDE_PLUGIN_ROOT}/server.js"]
    }
  }
}
```

The LSP server can use those fields plus `workspaceFolder`. Both server processes have the three path variables exported to them. Should we switch the MCP server to `http`, `sse`, or `ws`, references would resolve in `url`, `headers`, and `headersHelper` instead.

**Windows.** Our scripts shouldn't assume one separator. Claude Code writes most substituted paths with forward slashes, for example `C:/Users/you/...`, but leaves native backslashes in two cases: an exec-form hook (one that uses `args`), and a hook run through PowerShell. The second case arises by default on Windows when Git Bash isn't installed.